**Which host does the Anthropic Java SDK call if I configure nothing, and how can my integration tests aim it at a stub server?**

With no setting, the base URL is `"https://api.anthropic.com"`. You can change it in three places: the `baseUrl()` builder method, the `anthropic.baseUrl` system property, or the `ANTHROPIC_BASE_URL` environment variable. In test code, the builder is the most direct:

```java
AnthropicClient client = AnthropicOkHttpClient.builder()
    .fromEnv()
    .baseUrl("https://example.com")
    .build();
```

To leave the code untouched, keep `AnthropicOkHttpClient.fromEnv()` and set the property or the variable in the test run. When both are present, `anthropic.baseUrl` takes precedence over `ANTHROPIC_BASE_URL`, so a leftover system property hides a variable that your test setup exports.